Believing he had stopped work files from being copied out, Erik, an admin at a marine equipment maker on Claude Enterprise, is surprised to find a OneDrive spreadsheet saved on an engineer's computer by Claude. He had switched off "File downloads from connectors" and never enabled Cowork in the cloud.

Neither setting prevents this. Through the Microsoft 365 connector, Claude can save a copy even when "File downloads from connectors" is off. Cowork in the cloud is off by default on Enterprise plans, and with it off Claude can still save a copy in another cloud environment or on the computer where Claude is running. Saving copies covers some files and email attachments, is rolling out gradually, and isn't available to every organization.

To block file reads, a Microsoft Entra administrator revokes `Files.Read`, `Files.Read.All`, `Files.ReadWrite.All`, `Sites.Read.All`, and any other Files or Sites permission. Email attachments stay readable with `Mail.Read`.